**An agent that runs workflows but doesn't delegate to subagents**

If you want a Claude Managed Agents agent to fan work out through background programs, without delegating tasks directly to subagents, two settings are involved. Both capabilities default to on under the `multiagent_20261001` type, so direct delegation has to be switched off explicitly. The Python SDK call below enables dynamic workflows with `workflows` and sets `subagents` to `{"type": "disabled"}`. Managed Agents is a beta feature, and on Amazon Bedrock the `multiagent` block takes only the `coordinator` type.

```python
agent = client.beta.agents.create(
    name="Contract Reviewer",
    model="claude-opus-5-6",
    tools=[{"type": "agent_toolset_20260401"}],
    multiagent={
        "type": "multiagent_20261001",
        "workflows": {"type": "enabled"},
        "subagents": {"type": "disabled"},
    },
)
```